**Hash tiles in the Access Transparency transparency log**

Hash tiles, static cacheable sets of hashes in the C2SP tlog-tiles format, are the primary interface of Anthropic's Access Transparency transparency log (beta). The proof endpoints are a convenience. A tlog-tiles client that supports ECDSA note keys can compute inclusion and consistency proofs from the tiles itself. A generic client needs a thin wrapper that sends the `x-api-key` and `anthropic-version` headers and, for a parent-organization key, the `organization_id` parameter.